A reporter at a regional newspaper tells the newsroom's Claude administrator, Idris, that looking things up online seems to have been switched off. Idris wants to know whether someone flipped an organization-wide toggle, and in which direction.

He can check the Compliance API activity feed at `GET /v1/compliance/activities`. Activities of type `claude_organization_settings_updated` list changed settings in an `updates` array, and a web search change looks like this:

```json
{"type": "web_search_enabled", "previous_value": true, "current_value": false}
```

Three other on/off settings share that shape: `redact_content` for content redaction, `public_projects_enabled` for public projects, and `geolocation_enabled` for geolocation. For all four, `current_value` (after the change) and `previous_value` (before it) are optional booleans that may also be null. Idris should therefore read a null or absent value as unreported rather than as `false`.